**`Command failed with ENOENT: <command>` in Claude Code**

When Claude Code prints `Command failed with ENOENT: <command>` together with `Executable not found in $PATH`, the program named in the message could not be found through the `PATH` environment variable. Two fixes are possible: install the missing program, or add the folder that contains it to `PATH`. Either one needs a final step, which is to start Claude Code again from a shell that finds the program.